Either the model or the speed setting has to change for code that sends `speed: "fast"` to `claude-opus-4-8`, because that pairing produces an error. To retain the faster setting, move to Claude Opus 5.5 and leave `speed: "fast"` in place. To retain the model, which remains available, drop `speed`. The cause is the removal of fast mode for Claude Opus 4.8 on November 30, 2026. Applications whose fast mode requests may fall back to Claude Opus 4.8 should also inspect that model's fallback entry.